Kenji sponsors a Model Context Protocol proposal that is nearly finished. The author hands him the list that maps requirements to tests, and eight of the ten MUSTs are marked as skipped. He wonders whether to sign off.

That list is the traceability file (`sep-NNNN.yaml`) from SEP-2484, created 2026-03-27 and Final, and making such gaps visible is part of its purpose. SEP-2484 treats ten MUSTs with eight exclusions as a signal with two possible readings. The proposal may be genuinely hard to test, in which case the tracking issues say why. Or the test author stopped early, and then the sponsor should push back.

Kenji should read each `excluded` reason. Framework gaps, where behavior is observable but the framework can't express it yet, should link an `issue`. Requirements that are not protocol-observable need only the `excluded` reason.